Beatriz, an executive assistant, has a finished weekly digest from Claude and wants her manager and two department heads to look it over. Her first idea is to take screenshots and paste them into an email, then fix any complaints herself.

The digest is an artifact, the interactive page that Claude created in her conversation, and an artifact can be shared with a link. One condition applies: the people she invites need a Claude account, so she checks that all three reviewers have one before sending it. When the head of sales replies that lost deals should appear lower on the page, Beatriz doesn't have to edit anything by hand. She returns to Claude, describes the requested change and asks Claude to update the artifact.